**Q: I want to learn how to build software on top of Claude, start to finish. Does Anthropic have a structured course, or do I have to piece it together myself?**

Claude Academy, at academy.claude.com, offers a course called "Building with the Claude API". It opens with Accessing Claude with the API, then moves to Prompt evaluation, Prompt engineering techniques and Tool use with Claude. The middle of the course holds RAG and Agentic Search (RAG stands for Retrieval Augmented Generation), Features of Claude, and Model Context Protocol. After those come a module on Anthropic apps titled "Anthropic apps - Claude Code and computer use", a module on Agents and workflows, and a Final assessment that closes the course.